**Where the service principal's `id` goes during Azure Key Vault CMEK setup**

Creating Anthropic's service principal in your Entra tenant returns an `id` field that you should copy. There are two Azure CLI routes to it, the first for a new principal and the second for one that is already there:

```bash
az ad sp create --id 8635ae1a-3e5d-44e8-a4ed-e0f614466f87

az ad sp show --id 8635ae1a-3e5d-44e8-a4ed-e0f614466f87 --query id -o tsv
```

Later in the setup of a customer-managed encryption key (CMEK) for Claude, you grant this principal a role on your Azure Key Vault key with `az role assignment create`. The copied `id` is what you pass to that command as `--assignee-object-id`.